# Onboarding FAQ: Using Claude Code Beyond a Single Chat

**I'd like a hands-on introduction. Is there one built in?**

Yes. Run `/powerup` in the terminal, and Claude Code gives you lessons that are interactive and come with animated demos.

**Can I use Claude Code without an interactive session?**

You can. The `-p` flag runs Claude non-interactively, which is the way to use it in CI, in pre-commit hooks or for batch processing.

**How do I hand it the output of another command?**

Use a pipe. In the following line, `git log` produces a list of 20 recent commits, and `claude -p` receives that list together with an instruction:

```bash
git log --oneline -20 | claude -p "summarize these recent commits"
```

**I have several sessions working in parallel and I'm tired of switching terminals. What helps?**

Background agents address this. They let you monitor parallel Claude Code sessions from one screen instead of keeping track of separate terminals.

**I'm already in a session and want to check on something repeatedly. Do I need a script?**

The `/loop` command is the option suited to this. It runs in the current CLI session and is best for quick polling while the session is open.

**How do I keep these straight?**

Match each one to its purpose. Reach for `/powerup` when you want to learn, `claude -p` when a script, hook or CI job needs to call Claude, background agents when you're supervising parallel sessions, and `/loop` when you're polling from a session that you have open.